Does a PHP script have to hand its Claude API key to the client as an argument? It does not. In the Anthropic PHP SDK the main client finds a credential on its own: either the `ANTHROPIC_API_KEY` environment variable or some other configured credential, an `ant auth login` profile being one example. The class that behaves this way is `Anthropic\Client`, and a request can follow its creation directly:

```php
use Anthropic\Client;

$client = new Client();
$message = $client->messages->create(
    model: 'claude-opus-5-6',
    maxTokens: 16000,
    messages: [['role' => 'user', 'content' => 'Name three rivers in Europe.']],
);
```